A 1080p reel headed for a platform that prefers 4K masters is the QuickDesign skill's example of a finished, concatenated video that is too low-resolution for where it will be delivered. Two other situations call for the same fix: aging or lower-resolution footage that should be cleaned up ahead of publishing, and frames full of text or detail that would benefit from more crispness. For all three, the skill, found in the claude-plugins-community repository, recommends the Topaz upscaler `topaz-video-upscale`.